Unsetting an exported API key isn't necessary in order to run one command of the Claude Platform `ant` CLI under a stored profile. In the latest version of `ant`, provided no key or token is piped in, API requests can be made to disregard `ANTHROPIC_API_KEY` and `ANTHROPIC_AUTH_TOKEN`, and to leave out any `X-Api-Key` or `Authorization` line in `ANTHROPIC_CUSTOM_HEADERS`. Naming the profile through `ANTHROPIC_PROFILE` won't achieve this, because both credential variables take precedence over it. The flag that does is `--profile`.